**Once the customer's admin approves in Claude Platform OAuth, what lands on my redirect URI, and what am I supposed to verify?**

In Claude Platform OAuth (beta), `auth.claude.com` redirects the browser to your `redirect_uri` with three query parameters:

- `code`: the authorization code, which you exchange at `https://auth.claude.com/v1/oauth/token`.
- `state`: the value you sent in the authorization request.
- `iss`: the issuer, `https://identity.anthropic.com/users`.

Make two checks. Confirm that `state` matches what you sent, and confirm that `iss` is present and matches that exact URL. Its host differs from the `auth.claude.com` host of the endpoints. In Python, with the query parameters in `params`:

```python
valid = (
    params.get("state") == sent_state
    and params.get("iss") == "https://identity.anthropic.com/users"
)
```